The `tag-naming` skill belongs to the Timebase Historian plugin in the Claude marketplace. It reads and writes tag names for the Timebase Historian, a time series historian, using the industrial ISA conventions. Its listing names ISA-5.1 instrument identification, with `FIC-101`, `TT-205` and `LAH-301` as examples, and the equipment hierarchy of ISA-95 and ISA-88, whose levels include the site.